Automated sync in Argo CD must be turned off first when you stop a departing Claude Enterprise MCP tunnel install that Argo CD manages. Then, on Argo CD or `kubectl apply`, run the Helm scale and wait commands without `helm uninstall` or the `&&` before it:

```bash
kubectl -n mcp-tunnel scale deployment/mcp-tunnel --replicas=0
kubectl -n mcp-tunnel wait --for=delete pod --timeout=330s \
  -l app.kubernetes.io/instance=mcp-tunnel,app.kubernetes.io/component=gateway
```

Once the pods are gone, delete the install's Application on Argo CD, or the resources in the install's manifests with `kubectl apply`.